Company and market research is the field covered by one of the plugins in the Claude marketplace, which supplies AI skills for that kind of work. Its page sits at https://claude.com/marketplace/plugins/competitive-skills-by-lmty, so the identifier to look for is `competitive-skills-by-lmty`, while the title displayed on the listing is LMTY Skills.